Nobody on the four-person team behind a wedding-planning app knows whether the previous version of their agent server will run against the database as it stands after the upgrade. One engineer proposes loading the backup straight away, "to be safe."

For self-hosted Claude Managed Agents, the order when unsure is to try a redeploy first. A redeploy starts the old release on the migrated database and keeps every record if that release accepts it. A restore loads the database backup and loses everything written since the backup started.

Trying the redeploy doesn't close off the restore: an old release that refuses the migrated database leaves it unchanged. One caution applies to the attempt. Redeploying 0.16.x or earlier can make sessions that the new release served fail or end, and they can lose their `/workspace` files.